Claude Tag, Anthropic's name for Claude in Slack as a teammate, goes beyond diagnosis in the incident demo described for the "Claude Tag on-call" webinar. After its first read of an alert, Claude drafts the fix as a pull request, and a person merges it. Claude also briefs a responder who joins late and has a postmortem draft waiting. Anthropic states that people approve every action Claude Tag takes.